The client-side smoke test in the Video SDK Token Contract Test Spec, part of the partner-built Zoom plugin for Claude, is a five-step check run on all platforms: Android, iOS, macOS and Unity.

1. Request a token with the same `sessionName` pattern and a unique `userName`.
2. Join the session using the returned token.
3. Confirm the join success callback or event.
4. Start local media and verify the participant state event.
5. Leave the session and verify the cleanup callback or event.